An on-call lead whose service can afford very little downtime is uneasy about merging code that an AI wrote. He wants evidence from a company that holds a strict uptime bar and still releases quickly.

Stripe's Chief Executive Officer, Patrick Collison, speaks to this on Office Hours with Boris Cherny, a claude.com series. He said: "Stripe operates with five and a half nines of reliability. At the same time, we want to be developing and launching new products and features extremely quickly." He describes one Stripe engineer who merged 600 AI-written pull requests (proposed code changes) in six months with a single revert, meaning one had to be undone. Collison also explains why he expects AI to raise the quality of Stripe's code, which he presents as an expectation.